**How an MCP client learns that a server's prompts have changed**

A Model Context Protocol (MCP) client may want to know when the set of prompts a server offers is no longer the same. Under the 2026-07-28 specification, the client has to ask for that news: it requests it with the `promptsListChanged` filter field, and the message then arrives on the `subscriptions/listen` stream. Without that request, nothing of this kind is delivered. The message is an optional server-to-client notification whose method is `notifications/prompts/list_changed`, and the schema names its type `PromptListChangedNotification`.